**Sequence: From Fetched Addresses to Delivered File in the TRES Contacts Export**

The `tres-export-3rd-party-contacts` skill belongs to the TRES Finance plugin for Claude Code. It exports unidentified addresses, meaning external counterparties not yet named in TRES, as a workbook with a "Contacts" tab and an "Address details" tab. Its instructions to Claude cover the later part of a run as follows.

**Once the results are in.** If no unidentified addresses were found, Claude is to tell the user so. The likely explanation is that all counterparty addresses already exist in the contacts list.

**While building the workbook (Step 4).** Four formatting guidelines apply:
- Every tab gets a bold header row.
- Column widths are auto-fitted for readability.
- USD columns are formatted as numbers with Excel number formatting, and cells carry no $ prefix.
- "Contacts" is placed first and is active on opening, because the user works in that sheet.

**When saving (Step 5).** The XLSX goes to the outputs directory under a descriptive name along these lines:

```
tres_3rd_party_contacts_<org_name>_<date>.xlsx
```

Spaces and special characters in the name are replaced with underscores.

**When presenting the file (also Step 5).** Claude is to give a brief summary with three items: how many unique unidentified addresses were found, the total number of transactions involving those addresses, and a link to the XLSX file.

**At the close.** Claude then explains what each of the two tabs is for.